Knitters report that a pattern-adjustment assistant forgets how it worked out stitch counts. To investigate, the developer loads `Conversation` and `Message` records through the app's ORM, converts them to JSON for each turn and compares the turns. Everything matches.

The comparison looked at the wrong data. When a `thinking` block is replayed to the Claude API, the preserved-thinking prefix check asks whether the conversation before that block is unchanged in the request as it was sent. Re-serialization, where history changes as it is stored and rebuilt, is one of the things the check catches. A capture reconstructed from ORM or domain objects hides exactly that change.

The developer should capture at the HTTP layer instead, recording the outgoing requests themselves, and compare those from one turn to the next.